Mei, a student finishing a database assignment, sees Claude Code stop with a complaint about overload. She assumes she has used up her allowance and worries that each failed attempt costs her more of it.

On the Anthropic API, the message reads:

```text
API Error: Repeated 529 Overloaded errors. The API is at capacity — this is usually temporary. Try again in a moment. If it persists, check https://status.claude.com.
```

It means the API is temporarily at capacity across all users, and Claude Code has already retried several times before showing it. A 529 is not Mei's usage limit, and it doesn't count against her quota. She can try again in a few minutes, or run `/model` and pick a different model, since capacity is tracked per model. On other providers, the final sentence names a different place to check.